Some organizations can't use the credential endpoints of the Claude Tag API, a beta offered to Claude Enterprise organizations only. If a cleanup script in such an organization tries to delete one of a Bundle's credentials, the API refuses the request. The route that works is outside the API: an organization owner deletes the credential in claude.ai. A script can recognize this case by status `403` together with the error code `claude_tag_credentials_not_enabled`.